Jonas maintains a kanban board that opens within Claude. Its title bar shows his company's general logo, and he'd prefer the board's own symbol so users recognize it at a glance.

For an MCP App, which is an interactive interface inside a Claude conversation, a developer can declare an app icon. Claude can show it in place of the connector's icon or the listing's logo. The declared icon can appear in these places:

* The title bar, both in the side panel and in full screen
* The view's tab, where the panel shows views as tabs
* The app's tile on the **Artifacts** page, where the app has an entry point

Jonas declares it in the `icons` list of his server's `serverInfo`. He shouldn't promise that every customer will see it, because declared icons aren't available in every organization or conversation.